**I figured I'd shut off the whole Docker Compose stack for self-hosted Claude Managed Agents the moment the last session ends, then take the pre-upgrade backup. Sound OK?**

Two parts of that plan need to change. First, wait after the sessions drain, so that idle sandboxes save their memory store files. The wait is 1 minute longer than `CMA_SANDBOX_MAX_IDLE` in the old `.env`, which comes to 2 minutes by default.

Second, stop only the sandboxes. In the old Compose directory, run:

```bash
docker compose stop sandbox
```

If you use the egress gateway, add `cma-egress` to that command. Everything else in the stack stays up, because the backup needs the stack's database.